The protocol foundation step (Step 2, file `02-protocol-foundation.md`) of the clinical-trial-protocol skill in Anthropic's anthropics/healthcare GitHub repository gives Claude a fixed table of contents and tells it to use that table exactly. A Statement of Compliance comes first. Eleven numbered sections follow: 1 Protocol Summary, 2 Introduction, 3 Objectives and Endpoints, 4 Study Design, 5 Study Population, 6 Study Intervention, 7 Study Intervention Discontinuation and Participant Discontinuation/Withdrawal, 8 Study Assessments and Procedures, 9 Statistical Considerations, 10 Supporting Documentation and Operational Considerations, and 11 References.